**Can I strip empty thinking blocks from my Claude Fable 5.2 history?**

*I'm new to the Messages API and building my first tool loop. Some Claude Fable 5.2 responses include `thinking` blocks with nothing in them. They look like clutter, so can I drop them before the next request?*

Keep them. With Claude Fable 5.2, `thinking` blocks should go back to the API unchanged on every turn, and that includes the empty ones. Don't trim, rewrite or filter them.

The same rule holds inside a tool-use loop. When Claude Fable 5.2 asks for a tool with a `tool_use` block and you run it, your follow-up request should carry the `thinking` blocks from that response together with the tool results.